**Our finance lead and I want to build next year's budget with real formulas, with Claude pitching in. Is there something in Claude made for that, and can anyone use it?**

The match is Claude Sheets, the kind of Claude artifact best for a spreadsheet with formulas that you, your teammates and Claude edit together. A budget is a typical use, and so is a forecast. Two conditions apply: Claude Sheets is in beta, and it is available on paid plans. If you are on a paid plan, ask for Claude Sheets by name in a conversation, or describe the budget you want to build and let Claude pick the kind of artifact that suits the task.